# Handover letter: how our Claude API tools get called

Welcome to the team. Before you edit our tool list, here is how callers work in the Claude API.

A tool can have two kinds of caller. One is the model, which emits a `tool_use` block. The other is code running in the code execution tool's sandbox, which is called programmatic tool calling and needs `code_execution_20260120` or later. The optional `allowed_callers` property restricts which of them may call a tool.

Most of our definitions don't set it. That is deliberate: an omitted `allowed_callers` defaults to `"direct"`, so the model calls the tool itself.

Our bus timetable lookup, a user-defined tool, is open to both callers. The property is an array, so it lists two values:

```json
"allowed_callers": ["direct", "code_execution_20260120"]
```

Our fare calculator leaves `"direct"` out:

```json
"allowed_callers": ["code_execution_20260120"]
```

This second form guides Claude to call the tool only from within code execution.

When you debug the timetable lookup, check the `caller` field on the `tool_use` block in the response, which identifies who made the call. Sandbox calls are always tagged `code_execution_20260120`, even in requests that declare `code_execution_20260521`, so don't treat that field as a version report.

Three limits to remember when you add Anthropic-provided tools. `mcp_toolset` (the MCP connector, which needs a beta header) doesn't have `allowed_callers`. The wait tool (`wait_20261101`) answers it with a 400 error. The client toolsets `computer_toolset_20260801` and `browser_toolset_20260801` accept the value `["direct"]` and nothing else, so sandbox code can't be listed as their caller; `strict` and `input_examples` are unavailable on those two as well.